A developer looking for the beta flag that unlocks diagnostic data on caching in the first-party Claude API will not find one, because none is required. The switch is part of the request itself, the `diagnostics` object, and the request has to include it to opt in. This GA feature is called cache diagnostics. It is unavailable on Vertex AI and Amazon Bedrock and unverified on Microsoft Foundry and Claude Platform on AWS.